**Q: A coworker insists fast mode for Claude Fable 5.2 is exclusive to Anthropic's own API. We're on Google Cloud. Are we out of luck?**

Your coworker is mistaken. Fast mode is available for Claude Fable 5.2 in Messages API requests on both Google Cloud offerings: Claude Models on Google Cloud (Anthropic managed) and Claude Models on Google Cloud (Google managed). The other two places are the Claude API and Claude in Microsoft Foundry. Foundry has extra conditions: the deployment must be hosted on Anthropic, and fast mode there has its own model ID, `claude-fable-5-2-fast`.

Claude Mythos 5.2 also has fast mode in Messages API requests. Its platforms are listed separately under fast mode availability, so check those instead of assuming they match Claude Fable 5.2's.